**Q: Surely a streamed Claude request works through my entire fallback list before giving up? I've written no refusal handling on that assumption.**

That assumption doesn't hold for streams. The client-side fallback middleware (beta), which retries refused requests on models you list, can continue a stream only when it has a credit token. Some refusals come without one. The stream then ends in a refusal even though untried models remain on your list.

The cases where this happens are listed separately for each SDK, so check them for your language. Your code needs a branch for that outcome, and there are two options: send the same request again with streaming off, or deal with the refusal in your own logic.